Judging a CLAUDE.md file comes down to six questions. Does it list build, test and deploy commands, let Claude grasp the codebase structure, match the codebase as it is now, and give executable instructions? Those four carry High weight as commands/workflows documented, architecture clarity, currency and actionability. Does it record gotchas and quirks, and skip verbose or obvious content? Those two, non-obvious patterns and conciseness, carry Medium weight. The questions form the quick assessment checklist of the claude-md-improver skill (CLAUDE.md Management plugin, anthropics/claude-plugins-official), which puts its fuller rubrics in `references/quality-criteria.md`.